New files have stopped showing up in the bucket behind a cement producer's internal plant-log assistant. The engineer who spots it files a low-priority ticket for next week, assuming that the missing data will wait in a queue.

On Claude Platform on AWS, a workspace with Enterprise Frontier Safeguards (EFS, in beta) has a much shorter clock. EFS relies on your own bucket, and Anthropic can't write data to it for as long as it is failing. About 1 day after that data was sent, Anthropic deletes whatever it hasn't recovered. Data from early in the failure can therefore be gone long before next week.

The engineer should tell the company's Anthropic account team as soon as the bucket is seen to have stopped working, and treat the repair as urgent.